**Reviewing a teammate's PR and I see `.text()` called twice in a row when printing Claude's answer. Is that a typo?**

Both calls are needed, since they belong to different objects. A `Message` returned by the Anthropic Java SDK holds content blocks, the separate pieces of the reply, which you reach through `message.content()`. The first `text()` is on the content block, and its result is checked with `ifPresent`, so the lambda runs only when a text block is there. The second `text()` is on that text block and gives the text itself.

```java
message.content().forEach(contentBlock ->
    contentBlock.text().ifPresent(textBlock -> IO.println(textBlock.text())));
```

`IO.println` is JDK 25 style. On an earlier JDK, write `System.out.println(...)` in its place.